**Swapping a tool's implementation in the middle of a run**

To replace a tool that the Anthropic TypeScript SDK's beta tool runner executes, supply another runnable tool (one with a `run` function) under the same name. The swap is immediate, so even a call sitting in the message currently being handled goes to the replacement. A brand-new runnable tool becomes callable from the request in which its definition is sent. Both behaviors come from `BetaToolRunner.addTools()`, used with `betas: ['inline-tools-2026-09-15']`.

```ts
// updatedWeatherTool: a runnable tool named like the existing one
runner.addTools(updatedWeatherTool);
```